**How to capture preserved-thinking reports from a streamed response**

Streaming changes where the Claude Messages API delivers its report on replayed `thinking` blocks. These steps apply to models with preserved thinking, such as Claude Fable 5.2, where a block's signature must match the conversation sent before it.

1. **Opt in.** Send the beta header `thinking-binding-controls-2026-08-01` so the report, `input_transformations`, is included.

2. **Read it at the start of the stream.** The array arrives on the `message` object inside the `message_start` event. Code that inspects only the end of the stream will usually find nothing.

3. **Check the final `message_delta` too.** The array appears there a second time in one case only: a server-side model fallback in the middle of the stream.

4. **Interpret the entries.** `[]` means every block survived and none failed. Otherwise each affected block has one entry, typed `thinking_dropped` or `thinking_mismatch_allowed`.

5. **Verify your setting arrived.** If you set `thinking.block_binding.prefix_mismatch_behavior` and still see `thinking_mismatch_allowed`, the field was removed en route, since requests that set it never get that type. Do not count the turn as measured. The helper `drop_block_probe.py` calls such a run inconclusive.

6. **Draw nothing from a missing diagnosis header.** The unpublished `anthropic-thinking-prefix-mismatch` response header can be missed on streams, in which case the probe's `--stream` mode may print no "why:" line. A partner cloud's proxy is also not guaranteed to pass it along. Its absence tells you there is no diagnosis, while a break may still have occurred.